Staff at a freelance-marketplace company keep their replies to Anthropic's safety cases in an S3 bucket. A developer is considering a nightly backup in case Anthropic's review role overwrites those replies.

That role cannot do so. In customer-owned storage on Amazon S3, part of Enterprise Frontier Safeguards (EFS, in beta) on Claude Platform, the IAM role ending in `review` only reads and lists the team's responses under `review-responses/`. It can't write, change or delete a response, and it can't read a Transcript.

Its write access lies elsewhere. The `review` role writes, reads and lists Safety Cases under `review-cases/`. It writes summaries under `review-summaries/` and Safety Notices under `review-notices/`. It can permanently delete cases, summaries and Safety Notices. On the bucket's KMS key it has `kms:GenerateDataKey` and `kms:Decrypt`.